`paging-log.md` receives a line for each partial paging state under the fictional example ONCALL.md in Anthropic's oncall-kit. Three such states are defined. A pager-ack with no thread activity for 30 min while the condition persists gets one, and only one, in-thread nudge naming the still-firing signal, never a re-page. A signal that cleared and re-fired is a new paging decision. A page call that "succeeded" with no pager incident visible within 2 min takes the fallback path.